**Protecting a CA you already abandoned**

Even a certificate authority (CA) that you gave up on can still carry traffic. After a Claude Enterprise MCP tunnel reverts from a new CA to its old one, a proxy on any host, added hosts included, may keep presenting a certificate from the new CA, and revoking that CA would fail its requests immediately. Completing the reversal on every host removes the risk. Otherwise, the new CA's fingerprint belongs on the in-use list that gets compared with **Certificates**. For research preview tunnels, the procedure starts with release 3.0.0.